Model switches, `cache_control` markers and a reordered `tools` array are Tier 0 ("fine, not an edit") for the Claude API's preserved-thinking prefix check. The prefix check, on models such as Claude Mythos 5.2 and Opus 5.5+, requires the system prompt, tool set and earlier messages to match what a `thinking` block recorded. None of the three changes that prefix. A switch still faces the separate model check, which decides whether the current model can read the block at all.